tres-report-advisor is a skill in the TRES Finance plugin for Claude Code, which covers blockchain accounting workflows, ledger management and transaction analysis. The skill recommends the right TRES Finance report for a user's question. It triggers when someone asks which report to use, what report contains certain data or how to get specific information out of TRES, and when someone compares two reports. It also triggers on a stated goal that names no report, such as "month-end close", "auditor needs proof", "tax filing" or "reconciliation".